Memory and Dreams reached Claude Managed Agents, Anthropic's managed harness for running Claude as an autonomous agent, at different stages and under different headers. Memory entered beta on April 23, 2026 under the standard `managed-agents-2026-04-01` header. Dreams, which reorganize a memory store, followed on May 6, 2026 as a research preview. Trying them meant requesting access, and their endpoints were gated by the `dreaming-2026-04-21` beta header.